**An SDK service and a shell script disagree about a file list**

Priya runs a .NET service that lists uploaded files through `client.Beta.Files`, alongside an older shell script that calls the Claude API over raw HTTP. After she upgraded the Anthropic C# SDK, the two began returning differently structured results.

Version 12.44.0 (2026-08-27) explains the split. In that release the beta services `client.Beta.Files` and `client.Beta.Skills` stopped sending the dated headers `files-api-2025-04-14` and `skills-2025-10-02`. They began returning the same shapes as the generally available `client.Files` and `client.Skills`, with `Beta`-prefixed model type names under `Anthropic.Models.Beta`.

Raw HTTP requests that still send those headers keep receiving the beta shapes. Priya's script sends `files-api-2025-04-14`, so it gets the beta format, while her C# service has to be updated to read the generally available format.